**`rbac_group_order_version` and reordering**

`rbac_group_order_version` ties a reorder of RBAC Groups in Claude Code managed settings to the read that the change is based on. The caller sends the value from that read along with the new `rbac_group_order` to `POST /v1/organizations/claude_code/managed_settings/configuration`. If the order has changed since the read, the response is `409`, and the caller reads the order again and retries. This applies to the Claude Code Managed Settings API, which is in beta for Claude Enterprise organizations only.

```json
{
  "rbac_group_order": ["<first group>", "<second group>"],
  "rbac_group_order_version": "<version from the read>"
}
```